**No "please continue" message after a paused server-tool turn**

Adding a user message such as "please continue" is the wrong way to resume a Claude Messages API turn whose server tools, such as web search, ran out of iterations. The new request ends on an `assistant` message that holds the response's `content` exactly as received, including any `server_tool_use` block still lacking its result block. Earlier messages stay in place, and `tools` matches the previous request. This procedure handles the `pause_turn` stop reason on requests without the Resumable Messages beta, which uses a resumption token instead.